Kenji is adding small pictures beside each template in his Model Context Protocol (MCP) client for a mobile app, and he needs to decide which image formats his renderer has to handle.

The pictures come from the optional `icons` field of a `Prompt`, which MCP specification 2026-07-28 defines as a set of sized icons that the client can display in a user interface. The format rules apply to clients that support rendering icons, which now includes Kenji's.

Such a client MUST support at least `image/png` and `image/jpeg` (and `image/jpg`), formats described as safe and universally compatible. It SHOULD also support `image/svg+xml` and `image/webp`. WebP is a modern, efficient format, while SVG is scalable but requires security precautions. Kenji implements PNG and JPEG as the required minimum, then adds WebP, and adds SVG with those precautions in place.